Claude Code's auto mode, which sends each tool call through a safety classifier instead of asking the user for permission, was announced as the new default in an Anthropic article dated August 7, 2026. Anthropic said new sessions on Pro, Max, and Team plans would run in auto mode starting August 14. People who had already set a different default themselves might see a one-time prompt asking whether they wanted to switch. Anyone with a pinned default would see no change.